Naomi knows that one of her firm's investment platforms answers through a built-in chat helper and saves each question in her own history. She wonders whether an automated pre-meeting review would skip that platform to avoid leaving a trace. The alts-brief skill in Anthropic's Claude for Financial Advisors plugin, which briefs on a household's alternative investments, says it should not be skipped. Its rule is "Asking a platform's assistant is a read." A question put to a platform's own assistant reads that platform, even where the platform keeps the question in the advisor's history, so this is never a reason to leave the platform unread. In practice, Claude hands the subagent doing the read every tool it found for that platform, never a shorter list and never a note to avoid one.